**Where the tenant ID and client ID for Microsoft 365 come from in Claude for Government**

Two identifiers are needed before a Claude for Government administrator can let Claude reach Microsoft 365: a tenant ID and a client ID. Both come from the agency's Microsoft Entra administrator, who first registers an application in Entra, approves its permissions, and then passes the IDs along. This Entra work is the starting point for setting up the Microsoft 365 connector.